**When a chat counts as a session in Claude's enterprise analytics**

A successfully run Bash command, a created file, or an edited file: when Claude does one of these in a chat in Chat and Cowork unified, that chat is counted as a session for the day. Days are measured in UTC, so a chat with such activity on two UTC days is counted on both. This rule belongs to the Claude Enterprise Analytics API, where Anthropic is introducing it through a gradual rollout.